Suppose Compliance API local session listings and metadata lookups succeed, yet `GET /v1/compliance/apps/sessions/local/{session_id}/messages` returns 503 Service Unavailable for some pages. In a Claude Enterprise organization that encrypts under its own key, this pattern occurs when that key is disabled, revoked, or out of reach. The API does not label those messages `not_captured`. With a usable key, transcripts come back as usual, even though they are encrypted under the customer-managed encryption key.